**`/workflow-authoring` in Claude Code**

`/workflow-authoring` is a bundled Claude Code skill that loads the reference for writing dynamic workflow scripts. The reference covers the script API, resume behavior, quality patterns and worked examples. Claude normally loads it on its own before writing a script, so the time to run it yourself is before editing a saved script by hand. It is available when dynamic workflows are enabled and requires Claude Code v2.1.248 or later.